**One bridge for both .NET desktop samples of the Zoom Video SDK**

A C# app on Windows needs a C++/CLI wrapper to reach the native C++ Zoom Video SDK, and the WPF and WinForms samples use one wrapper between them. That shared bridge is the `ZoomVideoSDK.Wrapper` project, built from `ZoomSDKManager.h` and `ZoomSDKManager.cpp`. Beside it sits the second project of the WPF sample, the C# app named `ZoomVideoSDK.WPF`. Both live in the `videosdk-windows-dotnet-desktop-framework-quickstart` folder, as laid out in the Zoom plugin's UI Integration Guide for Zoom Video SDK Windows (Anthropic's knowledge-work-plugins repository).